`resolved to a loopback address` is an error from Claude Code's Bash sandbox. It means that the sandbox network proxy refused a hostname you had allowed, because the name points to your own computer. To fix it, add the hostname's IP address and port beside the hostname in the `sandbox.network.allowedDomains` list, as in this value:

```json
["myapp.test:3000", "127.0.0.1:3000"]
```